`/mnt/session/outputs/` is the directory where an agent in Claude Managed Agents (beta) writes files meant for the developer. In a cloud sandbox, the Files API captures whatever is written there during the session automatically, and the files can be listed and downloaded afterwards. Paired with uploaded input files, the directory completes a bidirectional file bridge: reference data goes in, and agent artifacts come out. Self-hosted sandboxes do not have this directory.